To configure a plugin through a series of questions, a Claude Code slash command can spell each one out in Markdown and have them asked with the AskUserQuestion tool:

```markdown
**Question 1 - Deployment target:**
- header: "Deploy to"
- question: "Which deployment platform will you use?"
- options:
  - AWS (Amazon Web Services with ECS/EKS)
  - GCP (Google Cloud with GKE)
  - Azure (Microsoft Azure with AKS)
  - Local (Docker on local machine)
```

After gathering replies, the command processes them, generates a configuration file, then confirms its creation and points the user to next steps. This four-step sequence is the basic interactive command template in Anthropic's plugin-dev command-development skill.